# How to move a Go project and the `ant` CLI to Claude API version 2026-10-21

This procedure covers a Go service on API version `2023-06-01` whose developers also use Anthropic's `ant` command-line tool. Both the Go SDK and the CLI first use `2026-10-21` at version 2.0.0, and both gain `/v2` in their Go module paths.

**1. Rewrite the SDK imports.** A new major version of a Go module has a new import path. Change the root import and every package beneath it:

| Before | After |
|---|---|
| `github.com/anthropics/anthropic-sdk-go` | `github.com/anthropics/anthropic-sdk-go/v2` |
| `github.com/anthropics/anthropic-sdk-go/option` | `github.com/anthropics/anthropic-sdk-go/v2/option` |

**2. Fetch the new module.**

```bash
go get github.com/anthropics/anthropic-sdk-go/v2
```

**3. Upgrade the CLI.** If you get `ant` from Homebrew or the release downloads, the command and downloads are unchanged, so upgrade to 2.0.0 as usual. If you use `go install`, insert `/v2`, since Go requires module paths from major version 2 onward to end in the version:

```bash
# Before
go install 'github.com/anthropics/anthropic-cli/cmd/ant@latest'

# After
go install 'github.com/anthropics/anthropic-cli/v2/cmd/ant@latest'
```

Search setup scripts for the first form. It still succeeds, but it delivers the latest v1 release, and no error or warning tells you so.

**4. Fix your code.** With the switch made, work through the breaking changes in `2026-10-21` and update whatever they affect. Apply the code changes that SDK 2.0.0 and CLI 2.0.0 require as well.

**5. Test, then release.** Run the integration against `2026-10-21` before it ships. Put the version upgrade and the breaking-change fixes in the same release.